**Worked example: an hour away from a Claude Code session**

A developer has a Claude Code conversation open in the terminal that has grown to 240K tokens, and she leaves her desk without sending another message. This example follows idle compaction, the feature by which Claude Code summarizes a long conversation that has been left idle.

- **At the start of the break:** The conversation goes idle. At 240K tokens it is above the 200K-token minimum, so it qualifies.
- **At about 54 minutes:** Claude Code compacts the conversation.
- **At one hour:** The prompt cache reaches its expiry, and the compaction has come just ahead of it.
- **On her return:** The terminal shows "Compacted while idle, before the prompt cache expired". Her next message doesn't have to reprocess the entire conversation.

Three changes to the scenario show where the limits lie.

Suppose the conversation held only 150K tokens. That is under the 200K-token minimum, so it would not qualify. The minimum can be moved with the variable `CLAUDE_CODE_IDLE_COMPACT_MIN_TOKENS`, provided she runs Claude Code 2.1.290 or later.

Suppose she came back after 20 minutes. The conversation would not yet have been idle for about 54 minutes, so no line beginning "Compacted while idle" would be waiting for her.

Finally, suppose her `settings.json` contained `"idleCompaction": false`. That entry switches idle compaction off, and like the variable it requires version 2.1.290 or later.